A help desk technician at a university press is asked why the tracing dashboard has no data from Claude in Word. He opens the add-in on an editor's machine, chats with Claude, and sees nothing wrong in the panel.

A clean panel proves little here. When Claude for M365 (the Claude add-ins for Excel, PowerPoint, Word, and Outlook) refuses the address of a custom OpenTelemetry collector, the task pane shows no message. The sign to look for is a single warning in the browser console of the task pane, and it starts with:

```text
[claude] Telemetry collector not used
```

If he finds it, the `otlp_endpoint` value has a fault: an invalid URL, a scheme other than `https://` or `http://`, an embedded user name or password, or an address leading to the add-in's own server. Custom collectors exist for Claude Enterprise organizations and direct-provider deployments.